**Q: Can Claude pull out people, companies and places as a list of records instead of a flat string?**

It can, and the named entity recognition example in the April 2024 Claude Cookbook recipe on JSON extraction with tool use shows how. The Python code defines a `print_entities` tool whose `input_schema` has one required property, `entities`. That property is an array, and each item is an object with three required string fields: `name` (the entity), `type` (such as PERSON, ORGANIZATION or LOCATION) and `context` (where it appears in the text). The sample text began "John works at Google in New York." In the sample run, with the model set to `claude-haiku-5-5`, Claude returned six entries, including this one:

```python
{'name': 'Google', 'type': 'ORGANIZATION', 'context': 'John works at Google in New York.'}
```